A market research firm's ticket reads: "Analysts go on the higher seat level, assistants on the lower one, decided at invitation time." The developer spends an afternoon hunting for the request field that would carry that choice.

There is no such field. When a Claude Enterprise (claude.ai) plan draws members from a finite pool of purchased seats, the Admin API's create-invite endpoint, `POST /v1/organizations/invites`, takes neither a seat nor a tier parameter. The seat is assigned automatically, from the lowest tier that still has availability. An analyst and an assistant invited back to back are handled by the same rule.

The developer replies that the invite call cannot express the requirement. What the caller does select is the organization role, `user` or `managed`. If no seat is free at all, the request fails with a 400 error instead of purchasing one.